Building a document one section at a time, by brainstorming possible content, curating it with the user and then refining the draft through repeated edits, is the aim of the middle stage in a three-stage writing workflow for Claude. That stage is Stage 2, "Refinement & Structure", and the workflow is the doc-coauthoring skill, whose instructions are in `skills/doc-coauthoring/SKILL.md` in Anthropic's anthropics/skills repository on GitHub.